To find out how fast his podcast show-notes generator "types," a hobbyist divides the visible words by the total seconds of each Claude API request. The result swings around in ways he can't explain.

The measure he is approximating is output speed, in tokens per second (OTPS). It describes how fast a Claude response arrives between the first token and the last, and thinking tokens are included.

His home-made figure departs from that in two ways. Total seconds include the time to first token, the wait before the response starts, which lies outside the window that output speed covers. Visible words leave out thinking, which output speed counts. The fix is to time from the first token to the last and count all output tokens, thinking included. In a task's approximate total time, output tokens divided by output speed is the part spent producing the response.